Priya maintains a support console built on the TypeScript Agent SDK. Her deployment restarts workers mid-conversation, and she runs Claude Code with `CLAUDE_CODE_RESUME_INTERRUPTED_TURN` so that an interrupted turn gets continued afterward. Her problem is that the chat log can't tell which reply came from the attempt that was cut off and which came from the continuation, so she has been comparing timestamps.

The `resume_reason` field answers this directly. Claude Code sets it on a turn that continues one a restart interrupted under `CLAUDE_CODE_RESUME_INTERRUPTED_TURN`, and it states why the turn is a continuation. The value is a short lowercase token, such as `interrupted_turn`. Priya can label any reply or result carrying the field as belonging to the continued turn and drop the timestamp comparison. The field requires Agent SDK v0.3.268 or later.